**Raters gave Claude's ticket routing explanations an average of 3.6 out of 5. Pass or fail?**

Short of the goal. On an example scale of 1–5, the target explainability score is an average of 4 or higher, so 3.6 falls below it. The explainability score evaluates the explanations Claude gives for its routing decisions on two qualities, their quality and their relevance, and human raters assign the scores. The 1–5 range is one example of a scale. Explainability is among the standard criteria used specifically when an LLM handles support ticket routing, alongside measures such as classification consistency, edge case handling, and prompt efficiency.